# Troubleshooting the pull request review crew in GitHub Actions

These questions concern the pull request review crew, the Claude agents in `pr-review-crew/` of anthropics/claude-quickstarts.

**I installed it and no run started. What now?**
Confirm the three install steps: the folder is copied in as `tools/pr-crew/`, `ci/review.yml` is copied to `.github/workflows/review.yml`, and your Anthropic API key is the repository secret `ANTHROPIC_API_KEY`. Then push any workflow. According to the crew's CI README, GitHub started no pull request runs in a brand new repository until a workflow had run once on a push.

**Why is my pytest run collecting tests I did not write?**
The copy may include `tinyshop/` and `tests/`. Both are meant to be left out for that reason.

**The check failed in enforce mode. How do I read it?**
Enforce mode, unlike the default observe mode, fails the check on a finding at or over the score line. The command line's exit code tells the outcome: 0 means nothing found, 1 a finding, 2 stopped and 3 the cap. That mode also offers fixes unless `offer_fixes = false` is set.

**After my push, a finding says "its test no longer runs here; a person decides". Does it count?**
It leaves the exit code and still counts for people. On each later push the crew reruns every earlier proof test on the new head without calling a model. A passing test makes the comment report the bug as fixed since, and a failing one keeps the finding. Findings that were never proven stay in the folded list, and no test is run for them again.

**The crew's fix did not stand, and my push did not get a new attempt. Why?**
Such a finding returns to the patcher, the agent that writes fixes, only when its file changed since the last review. If the file is unchanged, the comment keeps what the patcher said before.